**Claude Code sandbox, custom SOCKS proxy. How?**

Set `sandbox.network.socksProxyPort` to the local TCP port of the SOCKS5 proxy you run:

```json
{
  "sandbox": {
    "network": {
      "socksProxyPort": 8081
    }
  }
}
```

The value is a number. By default the key is unset, and Claude Code launches its own proxy for SOCKS traffic from sandboxed commands. Once you set it, your SOCKS5 proxy is responsible for filtering: Claude Code's domain lists and network prompts stop applying to traffic sent there. When `allowManagedDomainsOnly` is set, only managed settings can supply the port, and some configurations make Claude Code ignore it in project and local settings, so prefer user or managed settings.